**Does Pulpit AI just save pastors time, or do the people in the pews get anything out of it?**

Both groups benefit, according to Anthropic's Pulpit AI case study. For pastors, the Claude-based tool turns hours of content creation into minutes. For congregations, one sermon becomes multiple pieces of content that provide "spiritual nourishment" throughout the week and cater to diverse learning styles and preferences. Founder and CEO Michael Whittle stated the aim this way: "Our goal is for the local church pastor's voice to be the loudest in a Christian's life." CTO Andy Waters said the company is "increasing pastors' reach and scaling their ability to engage with their congregations."